**`RESULT_UNKNOWN_ERROR` (Zoom Meeting SDK error 6603)**

`RESULT_UNKNOWN_ERROR` is the name of error 6603 in the Zoom Meeting SDK. Although the name says "unknown", the Windows Meeting SDK troubleshooting guide in the partner-built Zoom plugin gives it a specific meaning: "Account is blocking your Meeting SDK application". The guide, part of anthropics/knowledge-work-plugins and written for SDK v6.7.2.26830, places 6603 among the error codes for OBF tokens and anonymous joins, next to errors 503 and 504.